# Alma: An AI Nutrition Coach in the Claude Marketplace

Alma is an AI nutrition coach listed in the Claude marketplace, at claude.com/marketplace/plugins/alma, under the line "Your nutrition data, inside every Claude conversation." The description of the product in that listing is Alma's marketplace presentation, and the claims below come from it.

**What Alma measures.** Three functions are attributed to Alma. It tracks what a user eats, it monitors 25+ micronutrients per meal, and it scores the quality of the user's diet in real time. The basis named for that scoring is Harvard's Alternate Healthy Eating Index.

**What travels into Claude.** Once a user connects Alma to Claude, the listing says, "your full nutrition context comes with you." That context is broken into four parts:

1. the meals the user has logged;
2. nutrient gaps;
3. Alma Score trends, meaning how the user's Alma Score has moved over time;
4. coaching history.

The record that Alma keeps about a person's eating therefore becomes available in that person's Claude conversations, according to the listing.

**Who it is meant for.** Alma's listing describes its audience as "anyone serious about eating better." It marks out the range with three groups: everyday health optimizers at one end, and GLP-1 patients and performance athletes further along. The phrasing presents these as points on a spectrum of intended users, spanning general health interest, a patient group and athletic performance, all served by the same meal tracking, micronutrient monitoring and diet scoring.